**Could hiding search results break my next request?**

*Nervous question. My loop sends Claude's response back to continue the conversation. If I put `"response_inclusion": "excluded"` on `web_search_20260318`, might the API remove something I need to resend?*

No. On the Claude Messages API, that setting removes only the nested `server_tool_use` and result pairs that a completed code execution call in the same response has consumed. Two kinds of results are always returned in full, whatever the setting says:

- results of searches that Claude called directly, outside code execution
- results from code execution calls that paused before completing

The API keeps these so that you can send them back in the next request. Your loop should therefore expect search blocks in some responses and pass them along.